**Structured data from an image: vision combined with tool use**

Two Claude API capabilities work together when an application needs fields out of a picture. Vision means that Claude accepts an image as part of a message. Tool use means that the developer describes a custom tool, and Claude can respond by asking to call it with specific input values. Combined, they let Claude read an image and return what it found as structured data. The Claude Cookbook recipe "Using vision with tools", published May 15, 2024, demonstrates this in Python on an image of a nutrition label.

The technique has three parts. First, the developer defines a tool whose `input_schema` lists the fields to extract. Second, the request carries the image, a text prompt and that tool together. Third, the application finds the `tool_use` content block in Claude's response and reads its `input`, a JSON object holding the extracted values.

Image and prompt travel in one user message. Its `content` is a list with the image block in first position and this text block after it:

```python
{
    "type": "text",
    "text": "Please print the nutrition information from this nutrition label image.",
}
```

The recipe's tool is named `print_nutrition_info`, and its model is `claude-opus-5-5`. For the sample label, the recipe displays this tool input:

```
{'calories': 200, 'total_fat': 15, 'cholesterol': 30, 'total_carbs': 30, 'protein': 5}
```

That object is the finished result. The code prints it directly, because the values Claude supplied for the tool call are the data the developer wanted from the label.